Every few weeks, a startup's CEO pastes the same long paragraph into her assistant, asking for the cost of a hiring plan and reminding it to involve the finance specialist. Sometimes she forgets the reminder.

A custom slash command in the Claude Agent SDK suits this. It is a predefined prompt template that a user triggers with shorthand, and its prompt can guide the main agent to invoke a subagent. In the Claude Cookbook's Python chief of staff example, `/budget-impact` expands to a full prompt defined in `.claude/commands`, which guides the agent to the financial-analyst subagent defined in `.claude/agents`. Her request can then begin:

```
/budget-impact hiring 3 senior engineers
```

The command is a shortcut for users and adds no agent capability; delegation still happens through the Agent tool. If `setting_sources` is set, it must include `"project"` for the commands to load.